A Safety Notice's `message` field holds the text of Anthropic's request, warning, or question in Enterprise Frontier Safeguards (beta). It runs to at most 2,000 characters and never quotes a Transcript, the readable copy of a prompt and response. The `case_ids` field beside it shows the subject: the IDs of specific Safety Cases (investigation requests), or an empty list when the notice concerns the organization as a whole.

```json
"case_ids": ["rvc_01Hq3Zt8KpWv5NcR2yLbXs7D"]
```